The system prompt is where a must-follow constraint for Claude should first appear. If a constraint absolutely has to be followed, state it early in the system prompt and then restate it near the end of the context. Doing so puts the rule at both edges of the context window, the positions that transformer attention patterns weight more heavily, and keeps it from existing only in the middle, where large language models are more likely to miss information.